Logging a call to HubSpot through Anthropic's Small Business plugin draws on calendar event details. The event's title fills `hs_call_title`, its start fills `hs_timestamp`, and the calendar supplies `hs_call_duration`. A summary of the call goes in `hs_call_body`, and the entry is linked to both the deal and the contact or contacts. The `crm-autopilot` skill does this on its call path, recording the result as a Call engagement, `CALL`.